**Q: I'm building a little history view on top of the Python Agent SDK. How do I get the earlier conversations, and do I have to `await` the call like the other async stuff?**

Call `list_sessions()`, and skip the `await`. In the Claude Agent SDK for Python this function is synchronous and returns immediately. It lists past sessions with their metadata as a `list[SDKSessionInfo]`, where each item has properties such as `summary` and `session_id`.

```python
from claude_agent_sdk import list_sessions

for session in list_sessions(directory="/path/to/project"):
    print(f"{session.summary} ({session.session_id})")
```

The `directory` argument filters the list to one project directory. It defaults to `None`, and when you omit it, as in `list_sessions()`, you get sessions across all projects.